**Q: For the plateau rule in my Claude eval tuning loop, I want the improvement threshold tiny so we keep squeezing out gains. Any reason not to?**

Yes: the threshold has to sit above the eval's measured noise floor, meaning the variation in score that appears without a real change. In an eval hill-climb, the plateau rule stops the loop once the target metric improves by less than a threshold, delta, for K consecutive rounds, with K at least 3.

A delta finer than the eval can resolve never fires honestly. Random movement between runs can exceed it and look like progress, so the rule no longer tells you whether the climb has flattened. Measure the noise floor before planning rounds, then choose a delta larger than that figure.